**Q: We want to audit how each deployment's outcome gets graded. I assumed the grading criteria are always inline text that I can read straight out of the Terraform data source. True?**

Not always. In the Anthropic Terraform provider's `anthropic_beta_deployments` data source, `items.initial_events.user_define_outcome.rubric` says how to grade the outcome, and it is either text or a file reference. The two forms have separate paths:

```
items.initial_events.user_define_outcome.rubric.text.content
items.initial_events.user_define_outcome.rubric.file.file_id
```

With a text rubric, `rubric.text.content` holds the rubric content itself. With a file rubric, the only attribute is `rubric.file.file_id`, the ID of the rubric file. An audit therefore has to handle both forms, since a file reference exposes an ID and not the wording.